A retired teacher who manages his own savings finds Anthropic's advisor plugin on GitHub and wonders whether it was made for people like him. The disclosure for Claude for Financial Advisors answers in its heading: "For Financial Professional Use Only." It says the plugin is intended only for appropriately licensed, registered, authorized or approved firms and financial professionals, so an individual investor is outside its intended audience. The disclosure describes the plugin as an AI-powered technology service that Anthropic provides to assist financial professionals. The listed tasks are research, analysis, information retrieval, issue identification, and the preparation of drafts, summaries, presentations and other work product.